The developer of a market research dashboard has an agent produce summary tables. So far she has asked it to paste each table into its reply and has scraped the text back into files by hand-written parsing.

Claude Managed Agents offers a direct route for finished files. What the agent writes to `/mnt/session/outputs/` during a session can be listed afterward from the Python SDK, by scoping the file listing to that session:

```python
files = client.beta.files.list(
    scope_id=session.id,
    betas=["managed-agents-2026-04-01"],
)
for f in files.data:
    print(f.id, f.filename)
```

`scope_id` takes the session's ID, and the call passes the beta identifier `managed-agents-2026-04-01` in `betas`. The entries are in `files.data`. Files mounted into the session show up in that list too, and `f.downloadable` tells the code which entries it can download.